Parent organizations, which store single sign-on (SSO) settings for Claude and Claude Console, come into existence differently depending on the plan. On an Enterprise plan, the parent is created automatically when the organization is set up. On a Team plan, it is created automatically the first time domain setup is started, even if SSO is never enabled. Both plans can therefore go straight to SSO setup. A Claude Console organization is the exception: no parent organization is created for it automatically, so action is required first.